Halfway through a transfer, a climate scientist finds only her oldest projects in her home folder and vaguely remembers pointing the desktop tool at a bigger drive. The standalone Claude Science app keeps work in a folder called `.claude-science` in the home folder unless the user chose another location. The app shows that location in Settings > Storage > Data location. A location chosen in Settings is also recorded in `.claude-science/config.toml`, on the line that starts with:

```
data_dir =
```

That line lets her find the drive without opening the app. When another location was chosen, `.claude-science` may also have an **orgs** folder holding earlier projects, which explains what she saw. At claude.ai/move-claude-science she adds work to Claude from both locations, one at a time, and doesn't delete either folder.